**Design Note: Context Management for a Queue-Processing Agent**

**Problem.** Our agent handles support tickets in sequence through the Anthropic Python SDK, and its conversation history keeps everything. The no-compaction baseline in the Claude Cookbook's November 24, 2025 compaction recipe has the same structure. It runs `claude-sonnet-4-6` on 5 tickets with 7 tool calls apiece, which comes to at least 35 tool calls. Nothing is dropped along the way, so the context at ticket #5 carries full details from all 4 earlier tickets.

**Goal.** The agent should be able to keep working when a run would otherwise pass the typical 200k token context limit.

**Approach.** Automatic context compaction meets this goal by compressing the conversation history whenever token usage exceeds a configurable threshold. In the Python SDK, the `compaction_control` parameter supplies it. The parameter gives automatic context management to tool-using agentic workflows whose conversations balloon as the agent iterates, which describes a ticket queue well.

**Consequence for the design.** At each compaction the history is cleared and the agent resumes with only a summary that the model wrote. Individual tool results from before that point are no longer in the conversation.

**Alternative.** Server-side compaction manages context automatically and requires no SDK-level configuration. The recipe recommends it for Opus 4.6.

**Decision.** If the agent is deployed on Opus 4.6, we use server-side compaction. If it runs on an older model, or if we want a cheaper model to produce the summaries, we use `compaction_control`.